# Code review: a script that dispatches Claude Code background sessions

The submitted script starts two background sessions with `claude --bg`:

```bash
cd /tmp/demo
claude --bg &
rm -rf /tmp/demo

cd "$HOME"
claude --bg
```

**Comment 1: trust has to exist before the script runs.** Claude Code asks you to accept a workspace trust dialog for a directory you haven't trusted. At a terminal in the session's own directory, the command shows that dialog and starts the session once you accept. A script is a place where no dialog can appear, so an untrusted directory produces a refusal:

```text
Workspace not trusted. Run `claude` in /path/to/project once and accept the trust prompt, then retry.
```

Run `claude` in the directory the message names, accept the dialog, and then run the command again. Restarting a session from a directory other than its own hits the same error.

**Comment 2: the cleanup races the startup.** If `rm -rf` removes `/tmp/demo` while the session is still starting, Claude Code doesn't start it and reports `Couldn't start a background session (working directory no longer exists or is not accessible: /tmp/demo)`. Recovery means recreating the directory or dispatching from one that exists. Drop the deletion.

**Comment 3: `$HOME` can't be trusted in advance.** Claude Code never saves trust for the home directory, so accepting the dialog there in an earlier session doesn't count. Expect `The home directory is trusted one session at a time`. Either run the command yourself from a terminal in your home directory, where the dialog can appear, or use a project directory.

Suggested revision, once the project is trusted:

```bash
cd /path/to/project
claude --bg
```